To scope a product metrics review, four things need settling with the user: the time window, whether attention goes to selected metrics or the whole product metrics suite, the goals or targets that serve as comparison, and events like outages, launches, seasonality or marketing campaigns that could account for movement. Claude is instructed to ask about each while collecting data under metrics-review, a skill in the Product Management plugin of anthropics/knowledge-work-plugins.